Two IT administrators at an architecture studio disagree about whether anyone let a drawing-checklist skill through after the automatic security check ruled on it. Neither finds the answer in old chat messages.

The Claude API's compliance activity feed has a dedicated record for this. The activity type `claude_skill_security_scan_override_updated` is written when an administrator allows a skill version despite its security scan's verdict, and also when that allowance is revoked. They can filter the feed for it:

```
GET /v1/compliance/activities?activity_types[]=claude_skill_security_scan_override_updated
```

An empty result has one possible explanation to rule out. If the skill works as a plugin, the feed records `claude_plugin_security_scan_override_updated` instead, so the administrators should query that type too. A page can hold fewer than `limit` activities while `has_more` is `true`, so they should keep paging until it is `false`.